# Design note: storing Connector Request Blocks in an admin tool

Our internal tool manages connectors for a Claude Enterprise organization through the Connectors API of the Claude API. That API is in beta and is limited to Claude Enterprise organizations. It is not offered to Claude Platform (Claude Console) organizations or to organizations with HIPAA readiness enabled.

**Key.** A Connector Request Block (`BetaConnectorRequestBlock`) stops members from asking for one directory connector. The object has no ID of its own and is addressed by `directory_connector.id`, so our table of blocks uses that value as its key.

**One identifier in three places.** The value is the ID of the connector's listing in the connector directory, prefixed `mcpd_`. It appears as `directory_connector.id` on Connector Requests and on Connector Request Blocks, and it is also the `directory_connector_id` path parameter of the Set Connector Request Block endpoint:

```
POST /v1/organizations/connector_request_blocks/{directory_connector_id}
```

The tool can therefore take the ID from a Connector Request and place it directly in this path.

**No existence check before writing.** If a block is already present, the endpoint returns it and leaves it unchanged. The tool does not need to look for a block before it sets one.

**Credential.** The endpoint accepts an Admin API key with the `write:connector_requests` scope, so the tool's key must have that scope. Each request also sends `anthropic-beta: ce-connectors-2026-09-16`, since omitting the header yields `404`.

**Display caveat.** A block on a connector that the organization has enabled takes effect once the connector is removed. The tool labels such rows so that administrators do not read them as already in effect.